**Only our employees use Claude. Do I need an "internal organization" for EFS?**

*New to this. We don't serve Claude to any customers; it's all staff use. "Internal organization" sounds like us, so is that how we get Enterprise Frontier Safeguards?*

No, the name is misleading in your case. The internal-organization route to Enterprise Frontier Safeguards (EFS, in beta) is for companies that serve Claude to their own customers and also want EFS for their staff's use, in a separate organization linked to the one with customer traffic. A company with no customers on Claude follows the standard EFS setup on Claude Platform instead, described in "Set up Enterprise Frontier Safeguards on Claude Platform."